The Securities and Exchange Commission (SEC) is where people in the United States can report suspected fraud if they believe an Anthropic stock scam has targeted them. They can also review investor alerts on Investor.gov. More generally, Anthropic suggests that targeted individuals consider contacting their local law enforcement or securities regulator, and that they consult a qualified financial advisor or attorney before making any investment decision.